The value `managed-agents-2026-04-01` is always present in the `anthropic-beta` header when the public beta Anthropic Terraform provider reads a Claude Managed Agents deployment through `anthropic_beta_deployment`. The provider-level `betas` go into the same header. When a configuration needs further header values on top of those two, it lists them in the data source's own optional `betas` argument.

```hcl
data "anthropic_beta_deployment" "with_betas" {
  deployment_id = var.deployment_id
  betas         = var.additional_beta_values
}
```